**Q: I measured token usage on two Claude agents. One is dominated by tool schemas, the other by tool outputs. Same fix for both?**

No, they need different pairs of Claude Platform features.

For the schema-heavy agent, look at tool search and prompt caching. Tool search loads definitions on demand instead of upfront, which shrinks baseline context. Prompt caching makes repeated, stable definitions cheaper, though they still occupy the same number of tokens.

For the output-heavy agent, the tokens sit in `tool_result` blocks, so consider programmatic tool calling and context editing. The first collapses a chain of calls into one script whose intermediate results never enter the history. The second removes old results once they are no longer relevant in a long conversation.